Alexandre Pesant, engineering lead at Lovable, stress-tested Claude Opus 4.6 on a side project involving complicated subway mapping and itinerary logic, where he had hit a wall with previous models. With max effort turned up, the model pushed past the point where he expected it to stall, and he said, "It went further than others." Anthropic's February 9, 2026 article also reported that he noticed a difference in autonomy, given the model's ability to use the browser and test on its own inside Lovable.